A property listing site asks Claude to turn agents' notes into JSON records. Most parse cleanly, but some long ones end mid-string, and now and then a reply doesn't fit the format at all.

With structured outputs on the Claude API (a JSON schema passed in `output_config.format`), a response that finishes normally is valid and parseable. The response's `stop_reason` field explains these two exceptions:

- `stop_reason: "max_tokens"` means the response hit its token limit, so the output may be incomplete. Increase `max_tokens` on the request.
- `stop_reason: "refusal"` means Claude declined for safety reasons, and the output may not match the schema.

The site's importer should therefore read `stop_reason` first. It raises the limit for the truncated listings and doesn't treat a refused response as a schema-valid record.